A developer who wants to see code execution or web search working before writing any code can begin from a template in the Claude Console. Templates for features like these come with Playground, the tool Anthropic used to call Workbench. The screenshot in Anthropic's rename announcement shows the Playground page in the Claude Console with its templates displayed.